After getting Anthropic's approval to switch off its staff review, an operations lead at a travel agency tries to set up a new area for the booking assistant. He names no storage of his own for conversation copies, and the request is rejected with HTTP 400.

The Claude API's beta Create Workspace endpoint (`POST /v1/organizations/workspaces`) gave him `transcripts_storage_required` in `error.details.error_code`. This code appears when the Workspace would have `inference_data_privacy.human_review` disabled while `inference_data_privacy.transcripts_storage` is not set to External Storage. The `transcripts_storage` setting decides where copies of the Workspace's transcripts go.

With human review disabled, the organization reviews its own flagged requests, and for this Workspace it can receive them only in that storage. He therefore needs to set `transcripts_storage` to External Storage. Sending `inference_data_privacy` requires `efs-2026-10-01` in the `anthropic-beta` header.